# Briefing for brand teams: what a clearance triage delivers

**Subject.** The `/ip-legal:clearance` skill in the ip-legal (IP Counsel) plugin, published in Anthropic's claude-for-legal GitHub repository, gives a first-pass check on a proposed trademark. The result is a memo of flags for attorney review, and it never concludes that a mark is clear.

**What the memo contains.** Its sections, in order, are Proposed mark, Knockout issues, Similar marks check, Confusion factors, Recommended next steps and Citation verification. The first of these sets down what was assessed: the exact text of the mark, whether it is a word, design or composite mark, the goods or services, the Nice classes and the jurisdictions. It also names the likelihood-of-confusion test used, such as du Pont, Polaroid or Sleekcraft, and explains why that test is the right one.

**What to expect at the end.** The skill directs Claude to finish each clearance output with concrete next steps, grouped according to the triage's findings.

**If the name itself has a problem.** Knockout issues are intrinsic bars, for example a mark that is generic or descriptive. When the triage finds one, the recommended options are to reframe the mark or to accept the descriptiveness bar and plan for secondary meaning over time. Attorney review comes before adoption.

**What applies whatever the outcome.** Every memo recommends a full clearance opinion from registered trademark counsel, sized to the investment riding on the mark. The skill illustrates the scale with a contrast: a name that will go on a product line and into a Super Bowl ad carries more weight than a name for a one-off pop-up.